# Troubleshooting: Claude Desktop logs in over SSH, but Claude Code doesn't start

**Symptom.** While connecting an SSH session, Claude Desktop shows one of these messages:

* `Remote setup failed`
* `Setup didn’t finish`
* `Couldn’t set up Claude Code on <host>`
* `Claude Code won’t start on <host>`

**Meaning.** Your SSH login was accepted. The failure came afterward, when Desktop tried to copy Claude Code to `~/.claude/remote/` on the remote machine or to start it there.

**Diagnosis.** Open the full error with **View details** on the error card, or **Technical details** under the **Test connection** button. Look for a code in square brackets.

| Code in the message | Action |
| - | - |
| `[CLI_UNRESPONSIVE]` | Wait a minute, then try again. |
| `[LINE_NOT_RUN]` | Carry out the checks that the message names. |
| Neither of these | Check the machine against Desktop's remote machine requirements. |

**More on `[LINE_NOT_RUN]`.** Some machines place a layer between the login and your shell, such as a `ForceCommand` wrapper, a command filter or a session recorder. If that layer refuses Desktop's commands before your shell runs them, ask the machine's administrator to let your account's commands through unfiltered.

**Escalation.** Two situations call for the administrator of the remote machine: the message returns after you followed the steps, or the message offers nothing beyond trying again or asking the administrator. Send them the whole message with its code, together with Desktop's logs.

**Third-party providers.** If your organization runs Desktop on a provider such as Amazon Bedrock, some causes and steps differ, so consult the third-party SSH guide as well.